A computer science student, Amara, is about to ask Claude to generate her first plugin agent for Claude Code. She wants to know in advance what shape the reply should have, so she can tell whether anything is missing.

According to the AI-Assisted Agent Generation Template in Anthropic's plugin-dev plugin, Claude returns a JSON object with three fields. `identifier` is the agent name, `whenToUse` says when the agent applies, and `systemPrompt` holds the agent's instructions. The template shows this shape:

```json
{
  "identifier": "agent-name",
  "whenToUse": "Use this agent when... Typical triggers include [scenario 1], [scenario 2], and [scenario 3]. See \"When to invoke\" in the agent body for worked scenarios.",
  "systemPrompt": "You are...\n\n## When to invoke\n\n- **[Scenario A].** [Description]\n- **[Scenario B].** [Description]\n\n**Your Core Responsibilities:**..."
}
```

Amara needs all three values, because each one has its own place in the agent file she creates afterward.